**Q: We run everything on Claude Opus 5.5 at `high` effort. What would we save by using it only as a fallback?**

On a SWE-bench Pro subset, Anthropic computed these results for Claude Opus 5.5, counting the failed cheap attempts:

| Policy | Solved | Cost per task |
| --- | --- | --- |
| Everything at `high` | 95.3% | $0.29 USD |
| `medium`, failures re-run at `high` | About 97% | About $0.24 USD |
| `low`, failures re-run at `high` | About 97% | About $0.17 USD |

At `low`, 13% of tasks failed the first pass. Adopt the policy for the saving: most of the small lift comes from having a second attempt, and re-running a `high` run's failures at `high` scores about the same for more money. It needs a failure signal such as tests, and failures take two runs' time.